**Cost question: my `claude-opus-5-6` lead has both a cheap worker and `self` available. How do I keep self-copies for the hard parts only?**

Say so in the lead's `system` prompt. In a Claude Managed Agents multiagent session (beta), the `{"type": "self"}` roster entry lets the lead spawn a copy running the same model, while the worker's tokens bill at its own model's rates. A research lead on `claude-opus-5-6` can be told:

> Keep verification and the final synthesis for yourself; spawn a copy of yourself only for a sub-analysis that needs your full capability.

Its `description` matches that role: "Plans and synthesizes research. A copy can be spawned to own one large sub-analysis." Checking and synthesis then stay with the lead, and bulk reading is directed to the `claude-haiku-5-5` worker.